**Teardown code with nothing to call**

The integration tests for a ski-resort concierge bot open about two hundred short conversations per run, each kept on Anthropic's servers so that later turns send only new messages. The developer wants a teardown step that finds those conversations, checks their contents, and removes them.

The tests use message threads, a beta Messages API feature enabled with the `message-threads-2026-08-12` header, and that teardown step can't be written. The Claude API has no call that lists threads, reads a thread, or deletes one. Removal happens automatically: each thread is deleted by the API at most 1 hour after it was last used. The suite can skip cleanup. To check what was said, the tests assert against the requests and responses that they recorded on their own side.